The DPA Review Checklist in the compliance-check skill of Anthropic's legal plugin sets out processor obligations to verify in a Data Processing Agreement. The processor must commit to process only on the controller's documented instructions, with an exception for legal requirements. Personnel authorized to process must have committed to confidentiality, and appropriate technical and organizational security measures must be described, with reference to GDPR Article 32. The checklist also looks for the processor's commitment to assist the controller with data subject requests, security obligations, breach notification, data protection impact assessments (DPIAs) and prior consultation. The skill is not legal advice.